**Writing the upload step for survey reports**

A drone-mapping company is scripting the upload of site reports to the Claude API. The developer has seen `@` in front of filenames elsewhere in the team's scripts for Anthropic's `ant` CLI and is unsure whether this step follows the same pattern.

It does not. A flag built to take a file path, such as `--file` on `ant files upload`, is given a bare path:

```sh
ant files upload --file ./site-report.pdf
```

The `@` prefix serves a different purpose. Inside a stdin body or a structured flag value, it marks a string that `ant` should replace with a file's contents, as in `data: "@./scan.pdf"`. `--file` already expects a path, so it needs no marker.